A wedding-venue booking site drafts replies to couples' inquiries with a Claude model that its contractor chose long ago. The new maintainer wants to move it to a current model and has been collecting forum comments about what might break, none of which she trusts.

The Claude Platform documentation has a page made for her starting point, titled "Migration guides." It gathers the guides for moving to the latest Claude models from previous Claude versions, so she can stop piecing advice together. The page is at https://platform.claude.com/docs/en/about-claude/models/migration-guide. She decides which model the booking site should move to and opens the matching entry: Claude Fable 5.2 and Claude Mythos 5.2, Claude Opus 5.6, Claude Sonnet 5.6, or Claude Haiku 5.5. A "Get help" list on the same page points to further references if she needs them.